**I want to match claude.ai project names to IDs with a spreadsheet lookup on the spend CSV. Will every row have a usable name?**

Only projects that are open to your whole organization will. The file from **Export CSV**, on the spend by project or tag page under Organization settings in claude.ai, shows **Private project** in place of the name of any project that isn't open to the whole organization.

A lookup keyed on names therefore fails for those rows, and several different projects can share the same placeholder text. Key your spreadsheet on the **Project ID** column instead, which holds the ID when you group by project. That ID is what the beta project tag endpoints take.